**Q: Surely one thinking setup works across every Claude model? I'd like to hardcode it once in our client wrapper.**

It doesn't carry over that way: the Claude API's thinking configuration differs per model. Three things affect a shared wrapper. First, whether a model can run without thinking is a per-model matter, and the Models API lets your code check it instead of relying on a list you maintain. Second, thinking has display options, which come with their own beta headers and streaming behavior. Third, which models write progress updates varies, so your interface shouldn't expect them from every model. The per-model details, along with how thinking relates to the effort parameter, are at `https://platform.claude.com/docs/en/build-with-claude/thinking.md`.